**File tools and `/ultrareview` in Claude Code 2.1.314**

Claude's file tools were changed in Claude Code 2.1.314 to ask before editing the local copy of an organization's server-managed settings. They already asked this way for the user's settings files. The `/ultrareview` command changed as well: it checks workspace trust before it runs git, which matches the behavior of `claude ultrareview`.